One database URL, two different users: that is what a developer for a film festival's submission-sorting agent discovers while preparing an upgrade of self-hosted Claude Managed Agents.

```text
postgres://olduser@db.example.com:5432/agents?user=newuser
```

The query, meaning the part after the `?`, names `newuser`, while the front of the URL names `olduser`. From any starting release, the upgraded server starts only if the query doesn't give a different user, password, host, port, or database from the rest of the URL.

The fix is to keep the query's value and delete the other one:

```text
postgres://db.example.com:5432/agents?user=newuser
```

The same repair applies to a conflicting password, host, port, or database name. The developer looks at each connection string in the database settings and edits the new release's files while the old release keeps running.